Before a Python research agent can run, it needs the SDK package and an API key in its environment. The key goes in a `.env` file as `ANTHROPIC_API_KEY=your_key_here`, and these lines read it in:

```python
from dotenv import load_dotenv
load_dotenv()
```

Both required packages come from one command:

```
pip install -U claude-agent-sdk python-dotenv
```

This is the Claude Agent SDK setup used in the Claude Cookbook's "The one-liner research agent" guide from September 12, 2025.